**Which teammates can open a Claude Tag session on claude.ai? Does it matter if the Slack channel is private?**

It matters. Either way, the person needs an account in the Claude organization paired with the Slack workspace. Given that, a session Claude Tag (Claude in Slack) ran from a public channel opens for any member of the workspace. One from a private channel is narrower: only that channel's members and the person who started the session can open it. Someone outside those groups sees a not-found page on claude.ai and should ask to be added to the private channel.